Before typing any command to request zero data retention (ZDR) for your customers on Amazon Bedrock, confirm that your AWS CLI is version 2.42.0 or newer and that your session has an hour or more to go, which calls for a role permitting sessions beyond an hour. That role also needs `sts:GetWebIdentityToken` and `sts:TagGetWebIdentityToken`. With those in place, the opening command gives AWS the means to confirm your ownership of the account to Anthropic, a setting called outbound identity federation:

```bash
aws iam enable-outbound-web-identity-federation
```